Brightdeck, the presentation plugin in the Claude marketplace, exposes tools whose names all begin with `deck_`. Four of them are named for creating or updating a presentation, and three more for answering questions, approving a plan and getting a task's status:

```
deck_create_presentation
deck_create_presentation_v2
deck_create_blank_presentation
deck_update_presentation
deck_answer_questions
deck_approve_plan
deck_get_task_status
```

These seven are among the 15 tools that Brightdeck's marketplace listing names.